**Troubleshooting a missing UI resource URI**

Your MCP server sets `ui.resourceUri` on a tool, yet your TypeScript Agent SDK application (v0.3.280 or newer) finds no URI there. Start with the server's `tools/list` response and inspect its `_meta`. Look for a `resourceUri` that isn't a `ui://` string, a `visibility` entry other than `"model"` or `"app"`, or a `ui` object over 4,096 characters when serialized as JSON. Claude Code rejects the object for any of these, and the telltale symptom is a `_meta.ui` in `McpServerStatus` reduced to `visibility` alone.